**Task budgets count each message once**

Task budgets (`task_budget`, Claude API beta, `task-budgets-2026-03-13`) charge a message the first time only. Anthropic's three-request example shows the effect: the user message went out three times and the first assistant message twice, for about 20,820 input tokens transmitted overall. Spend came to 19,000 of the 100,000-token budget. Neither the cumulative payload nor the prompt-cached input, which was larger still on requests 2 and 3, tells a developer how much budget Claude has used.